`read:members` is the scope used to read custom roles in a Claude Enterprise organization. It goes on a scoped key that the primary owner creates in claude.ai. Such a key, with scopes matching the call, is how Claude Enterprise organizations use four endpoint groups under `client.beta.organization` in current Anthropic SDK releases: the Claude Enterprise Analytics API (`.analytics`), role-based access control (RBAC) groups (`.rbac_groups`), RBAC roles (`.rbac_roles`) and spend limits (`.spend_limits`). An `sk-ant-admin` key is not the credential for these calls.